A publisher's developer has written a rule that rejects unreleased manuscripts when editors attach them on claude.ai. He is now sketching a cleanup job to delete rejected uploads afterward, assuming they land somewhere first.

An enforced file check makes that job unnecessary for the denied upload. File checks are an Inference hooks beta for Claude Enterprise organizations, in which the organization's AI security server answers each covered upload with a verdict. On `allow`, the file proceeds as usual. On `deny`, that upload is refused: Anthropic doesn't store the file or pass that upload to Claude.

This holds when **Check files** and **Enforce verdicts** are on, outside shadow mode and inside the rollout percentage. His server returns `deny` for a matching manuscript and `allow` otherwise. One exception matters: a plain text file that the app reads itself travels as message text, which gets no file check.